Priyanka had joined a small logistics company as a junior developer, and her first ticket involved the communication APIs that the company used from Infobip. She already kept Claude open for most of her working day and wondered whether she could look things up in the vendor's documentation without leaving it.

A plugin exists for that purpose. It is called Infobip Documentation, and it is listed on the Claude marketplace at claude.com/marketplace/plugins/infobip-documentation. The listing sums up its job in one line: "Search and browse Infobip docs from Claude".

To get it, Priyanka opens that marketplace page and selects the "Add to Claude" link, which opens in a new tab. With the plugin, she can search Infobip's docs for a specific topic or browse through them, both from Claude.